Agent loop efficiency is a latency lever for agents built on the Claude API, covered in the Claude Cookbook notebook "Latency Optimization on the Claude API". It has three parts. Compaction, the condensing of an agent's accumulated context, runs in the background so that no turn waits on it. Independent work is handed to subagents, which are separate agents given a piece of the task. The loop is also arranged to make fewer round trips.